`anthropic_beta_environment`, `anthropic_beta_vault` and the other Managed Agents types in Anthropic's beta Terraform provider need a Claude API credential that acts in one workspace. Four credentials qualify. The first is a plain `ant auth login`. The second is a Workload Identity Federation profile with the `workspace:developer` scope. The third is an API key scoped to a workspace. The fourth is an unscoped API key with `workspace_id` set in the provider block, which works from provider 0.2.0 and excludes Admin API keys.